**What a `list_cost` total omits**

`list_cost` (`listCost` in Java and PHP, `ListCost` in C# and Go) can be added across the threads of a Claude Managed Agents workflow run (beta), but the sum has two shortcomings. Session runtime isn't part of it. Each thread's figure has also been rounded on its own before the addition. Treat the result as a partial total for the run, which is one execution of an agent-written program.